**Q: My manager hopes that entries drafted with the journal-entry-prep skill from Anthropic's finance plugin can go straight into the ledger, since the skill knows the accounting. Is that how it is meant to work?**

No. The journal-entry-prep skill, part of the Finance & Accounting plugin in Anthropic's knowledge-work-plugins repository on GitHub, opens with a warning: "This skill assists with journal entry workflows but does not provide financial advice. All entries should be reviewed by qualified financial professionals before posting." The review applies to all entries, with no exception for routine ones such as monthly depreciation or a recurring accrual. The skill helps with preparing debits, credits and supporting documentation for month-end close, and a qualified person checks the result before it is posted.